Amara's robotics team wants one shared benchmark for automated review, instead of each engineer keeping a private list of troublesome pull requests. She also distrusts any list that nobody has verified.

With `/eval-builder` in Claude Code (public beta, v2.1.346 or later, Claude subscription), Claude proposes the test set, the past pull requests that `/code-review` will be run on, and a person checks it. For each bug-introducing pull request, Amara confirms two things: that it really introduced its bug, and that the description is right. Then she tells Claude to save the set to this folder:

```text
.claude/code-review/eval/
```

To share the test set with her team, she commits that folder. On later runs of `/eval-builder`, Claude reuses the saved set.